# Decision guide: privacy settings, incognito chats, or leaving a detail out

Users of Claude Free, Pro and Max have three ways to manage what they share with Claude. Model Improvement is the privacy setting through which a user allows chats to help improve Claude.

**You want to change your overall choice.** Open the privacy settings at claude.ai/settings/data-privacy-controls. You keep full control over your privacy and model improvement settings, and you can adjust them at any time, so an earlier choice can be revisited.

**You have Model Improvement on, but want one chat kept out of it.** Use an incognito chat. Incognito chats are not used to improve Claude even while Model Improvement is enabled, so the setting can stay on for your other chats.

**The detail is highly sensitive.** Consider whether the chat needs it at all. Anthropic protects the data that consumer users share, yet it still recommends being thoughtful about these categories:

- Financial information, including an SSN, credit card numbers and bank account details
- Health records or medical information
- Passwords or private login credentials
- Confidential business or personal documents

**The exception to weigh.** Anthropic runs safety classifiers, and a conversation that they flag may still be put to four uses: improving Anthropic's internal trust and safety models, detecting harmful content, enforcing its policies, and advancing its safety research. This applies to consumer accounts, including Claude Code used with a Free, Pro or Max account. Read the statement about incognito chats together with this exception.